Jonas, a data engineer, has a slow check that inspects each command before Claude Code runs it. Today a call inside one of Claude's scripts was refused, and later an ordinary call that was not part of any script was refused with the same words: `the hook did not finish`.

His session uses Code Mode, the experimental Claude Code feature in which Claude writes JavaScript that makes tool calls. In Code Mode, this error means that his `PreToolUse` hook gave no decision, for one of two reasons: the hook timed out, or an agent hook ended without a decision. The second refusal is also expected, because after Claude runs code, the error can appear on tool calls outside code too. Since Jonas's check is slow, a timeout is the first thing to look at, and raising the hook's `timeout` is one available fix.